**Where the fraud-review cookbook's example data comes from**

The example data for Anthropic's fraud-review cookbook on MongoDB Atlas and Claude Managed Agents is a plaintext fixture. In the claude-cookbooks repository it sits in `../example_data/mongodb_on_cma/`, a path given relative to the `mongodb_on_cma` setup package. Two modules of that package have related but separate jobs. Seeding the Atlas collection belongs to `tools.py`, while loading the fixture from the example-data directory is the work of `seed.py`.